**Q: I assumed the risky part of a legal hold is getting the notice's wording right. Is that how Anthropic's litigation-legal skill sees it?**

No. The legal-hold skill in the Litigation Counsel plugin (anthropics/claude-for-legal) calls a legal hold "the most mechanical high-stakes document in-house counsel writes" and says the notice itself is templated. In its view the failure modes are operational: a hold is issued too late, scoped too narrowly, never refreshed, or never released. The skill covers four phases, which it writes as issue → refresh → (release) → track. It adds that the portfolio already flags missing holds, and that this skill is the one that writes them.